# Migration checklist: moving an existing Claude API agent to async tools

Async tools on the Claude API let your application answer a slow tool call immediately with a *running result* and send the tool's output later as a *late result*. The agent then doesn't fall silent while the tool works. Work through these checks before changing an agent that is already in use.

1. **Confirm the fit.** Async tools are meant for custom tools that take minutes. Review the agent's other features too, because some have limits with async tools or aren't available.
2. **Check the prerequisites.** You need a model that supports async tools and a tool loop of your own. If requests go through the SDK or the CLI, upgrade to the latest version.
3. **Search your tools for the name `wait`.** A custom tool with that name doesn't count as the wait tool, and `tools` can't hold both. Rename yours.
4. **Declare the wait tool.** It lets Claude wait for a result. Without it, Claude could only check on the work repeatedly or end its turn with nothing to say.

   ```json
   { "type": "wait_20261101", "name": "wait", "max_wait_seconds": 600 }
   ```

5. **Send it from the first request.** Keep the entry on every later request that sends `tools`. Introducing it mid-conversation changes `tools`, which affects prompt caching and preserved thinking.
6. **Keep it once async results exist.** A request whose `messages` contain a running result or a late result must have the entry, even when all calls have ended.
7. **Build the timer.** The API tells Claude the value of `max_wait_seconds` but doesn't enforce it, so applying the limit is your application's job.